# Decision guide: can I schedule a task in Claude, and where do I start?

**First, check the plan.** Scheduled tasks, which Claude runs automatically on a cadence or on demand, come with every paid plan: Pro, Max, Ultra, Team, and Enterprise. They exist in both Claude Cowork and the new Claude experience. In a Team or Enterprise organization, an admin controls access to Cowork through the admin toggle.

**Second, check the device.** Cowork availability differs by surface:

| Plan | Desktop | Web and mobile |
|---|---|---|
| Pro, Max, Ultra | Available | Available |
| Team | Available | Available in beta |
| Enterprise | Available | Available when an owner enables it |

**Third, look at the message box.** The new Claude experience merges chat and Cowork into one. It is rolling out to Pro, Max, and Ultra, while Team and Enterprise plans have it where **Chat and Cowork unified** is turned on. A message box that no longer offers "Chat" and "Cowork" options means you are in the new experience.

**Then pick a starting point.** In the new experience, any conversation works. Tell Claude what the task is and how often it should run, answer whatever it asks about the schedule or the task, read the name, schedule, and instructions it proposes, and click "Schedule." If the two options still appear in your message box, begin in Cowork by clicking "Scheduled" in the left sidebar and then "New task."